**We call Claude through bedrock-runtime in one service and Microsoft Foundry in another. Is token counting stable on both, and what about data retention?**

Token counting is stable on both. On Amazon Bedrock (bedrock-runtime), it works through Amazon Bedrock's `CountTokens` API, which is the detail your first service needs. Microsoft Foundry has stable status as well.

The other platforms with stable token counting are the Claude API, Amazon Bedrock, Claude Platform on AWS, and Claude Models on Google Cloud in both the Anthropic managed and Google managed forms.

As for retention, the feature is eligible for zero data retention, abbreviated ZDR. That eligibility has a condition: restrictions apply to Covered Models.